Calling tools works; the other features in the Model Context Protocol (MCP) specification currently do not. A developer planning a Messages API integration with a remote MCP server should therefore check whether the project needs anything from that server beyond tool calls. If tools are all it needs, the fitting feature on Claude Platform is the MCP connector, which is in beta and gives access to MCP tools through the Messages API.